Two setup gaps are worth checking together when an end customer's request fails. One is a region, such as `us`, whose bucket isn't active yet. The other is a Google Cloud project for which the platform never turned on EFS. On Claude Models on Google Cloud (Google managed), where Enterprise Frontier Safeguards (EFS) is in beta, the error that directs a platform to verify these two conditions is `storage_bucket_required`.